**Q: If one of my app's customers abuses Claude through our product, doesn't our entire organization get banned? I've been assuming there's no way around that.**

User profiles address this case. When a platform built on Claude creates a user profile (an opaque ID for a single end customer) and sends it with each request for that customer, Anthropic can distinguish one customer's traffic from another's. If misuse shows up, a restriction or a ban can then be applied to the single user profile involved instead of to your organization as a whole. This depends on sending the right profile ID on every request, since that ID is what separates each customer's traffic.